**When the SDK auto-resumes a turn across several requests, do I have to add up token usage myself?**

No. When the SDK resumes automatically under the Claude API's Resumable Messages beta (header `resumption-2026-10-08`), the `usage` you get back is already the total for the turn, not just for the final request.

There is one exception. If more than one model served the turn, `usage` covers only the last of those models. To account for every model involved, read `usage.iterations`, which covers them all. Usage tracking that reads only the top-level `usage` is complete for single-model turns, but it leaves out the earlier models' share when a turn was served by several.